**Q: I have several scheduled tasks in Claude Code on the web. How do I find out that one failed, and why, without digging through every run?**

Start with the task list. Claude Code 2.1.334, released December 1, 2026, improved scheduled task status in Claude Code on the web so that the list could say a cloud task's last run failed, didn't run or needed input. For the cause, History could say why a run failed.

That release also made most cloud runs link back to their task (most, not all), and a task's page began labeling a connector that needed connecting or had been removed. When a task uses a connector, its page is the place to check for those labels.